**The catch block that never fires**

Priya's shipping assistant treats failed parcel lookups as successes. She wrapped the call in `try`/`catch`, yet the handler stays silent when the lookup tool breaks. Her program is a TypeScript Model Context Protocol (MCP) client, and the explanation is that a failing MCP tool returns a result rather than throwing.

The check she is missing is `result.isError`. The TypeScript client in the "Build an MCP client" tutorial passes the flag on to Claude:

```typescript
toolResults.push({
  type: "tool_result",
  tool_use_id: toolUse.id,
  content: toolResultContent(result),
  is_error: result.isError === true,
});
```

Here `result` comes from `this.mcp.callTool(...)`, and `toolResultContent` is the client's own helper. Her `catch` block is still needed: `callTool` throws a `ProtocolError` when the server rejects the call or the result doesn't match the tool's output schema.